**Keeping one look across several Claude generations**

Several pages generated one after another can share an aesthetic when the system prompt fixes that aesthetic. The Claude Cookbook frontend aesthetics guide (October 21, 2025) demonstrates it in Python with a renewable energy dashboard. A theme description is added to the base system prompt (the instructions for self-contained HTML), and the notebook's helper sends both to `claude-sonnet-5-5`. An addition of this kind is a theme-constraint prompt. The example below is trimmed to two of its five bullets:

```python
SOLARPUNK_THEME_PROMPT = """
<always_use_solarpunk_theme>
Always design with Solarpunk aesthetic:
- Warm, optimistic color palettes (greens, golds, earth tones)
- Retro-futuristic typography
</always_use_solarpunk_theme>
"""

generate_html_with_claude(BASE_SYSTEM_PROMPT + "\n\n" + SOLARPUNK_THEME_PROMPT, "Create a dashboard for renewable energy monitoring")
```